**Extra token usage from a second model in Claude Code**

On a subscription plan, tokens spent when Claude consults a second model in Claude Code draw down the plan's usage limits, unless that model is Fable and the plan bills Fable usage to usage credits, in which case credits are charged. On an API-billed account, the same tokens cost the second model's own input and output prices. Either way they are additional to what the main model uses. These charges come from the advisor tool, a deprecated feature whose every call has the advisor model read the conversation.